Members of a birdwatching club upload photos and want a written note on the likely species. The volunteer developer also hopes to get an illustrated field card back, and she would rather not copy model limits into her code by hand.

Claude Sonnet 5.5 (`claude-sonnet-5-5` on the Claude API) handles the first wish: it accepts text and images as input, so a photo and a question can be sent to it. Its output is text, which means the species note can come from the model but the illustration has to come from somewhere else in her app.

For the limits, Claude Platform provides the Models API, which lets a program query a model's limits and capabilities. Her app can ask it about Claude Sonnet 5.5 and use the answer in place of hand-copied numbers.